# Design note: making a "no deleting files" rule hold in Claude Code

**Goal.** A team wants one rule, that Claude does not delete files through the shell, to apply in the main conversation and in subagents, the agents that handle delegated work.

**Instructions.** The rule is written in `CLAUDE.md`, but not every agent receives that file. The built-in Explore and Plan agents skip it at startup, so prompts that delegate to them restate the rule. Custom subagents load `CLAUDE.md` the way the main conversation does unless `omitClaudeMd` is set in their definition, so we remove that field from any agent that should follow the file. In the remaining custom agents the rule also goes in the agent file body, which serves as that agent's system prompt.

**Permissions.** A deny rule of `Bash(rm *)` was considered as the only block and rejected. Claude Code matches Bash rules against the literal command string instead of the underlying executable, which leaves `/bin/rm` and `find -delete` unblocked.

**Hook.** A PreToolUse hook does the blocking of those commands. The same hook also checks file changes, so its `matcher`, the string that selects tools, names three of them:

```
"matcher": "Bash|Edit|Write"
```

**Separator choice.** We use `|` and not `,`. Claude Code v2.1.191 or later accepts either as a list separator, but earlier versions take a comma as a literal character, so a matcher like `"Edit,Write"` matches nothing and the hook never fires. A teammate on an earlier version would otherwise have to upgrade.